**I'm new to the TestDino plugin. If I ask Claude to add a release or change one that exists, it goes through dedicated write tools rather than the lookup ones, correct?**

Correct. For release changes in a TestDino project, the plugin's `testdino-releases` skill instructs Claude to use `create_release` or `update_release`. This is the fourth and last step in the skill's preferred flow, listed after calling `health` when the `projectId` is unknown and after the two lookup tools, `list_releases` and `get_release`. A request to create a sprint release maps to `create_release`, and a request to change a release's dates or status maps to `update_release`.